Discovering state from the local filesystem is something Claude's latest models do extremely effectively, according to Anthropic's prompting guidance for current models (Claude 4.6 and later models and Claude Haiku 4.5 included). A developer whose agent leaves progress notes, test status and git history on disk can take advantage of this at the point where a context window is cleared. The option to consider is starting fresh, meaning a brand new context window used in place of compaction. It is a choice suited to some cases, not a rule for every task.